**Q: I'm new to Claude Pro and a bit confused. How much of my weekly allowance can I spend on Fable 5.1 before it starts costing money?**

None of it. On Pro plans and standard seats on Team plans, Claude Fable 5.1 isn't part of the plan's usage limits, and neither are Fable 5.2 and Fable 5. They run on usage credits from the start. Usage credits are pay-as-you-go: they let you pay for usage beyond what your plan includes.

One exception is temporary. The limited-time Claude Fable 5.2 launch offers give subscribers on eligible paid plans extra Fable usage. Outside those offers, plan on paying with credits whenever you use a Fable model on Pro or a standard Team seat.